**The pair diff as proof of a single fix**

The pair diff is the output of `prefix_diff.py` for a conversation's first-break pair, the two Claude API requests between which preserved thinking first broke. It lists one attribution line for each edit to earlier history, such as `system[0] changed at char 78`. On models like Claude Fable 5.2, those edits invalidate later `thinking` blocks. The pair diff verifies an individual fix: the fix is right when the specific line that it targeted disappears from the first-break pair, even if other lines remain.